An interior design studio's assistant uploads each client's mood board picture to Claude Platform when a project opens. Later, when a designer asks Claude which paint colors suit the board, the code ignores that upload, reads a local copy, encodes it and packs the whole thing into the request.

The second step can point at the first. The upload went through the Files API, and the Claude Messages API has a delivery method made for that case. In the image content block (`"type": "image"`), set the `type` inside the nested `source` object to `file`. The block then references the uploaded mood board instead of embedding its bytes, as `base64` does, or naming a web address, as `url` does.

The designer's question goes in a `text` block in the same message. Supported media types for images are `image/jpeg`, `image/png`, `image/gif` and `image/webp`.